Devin's fintech startup uses a home-grown coding bot as well as Claude. He wants that bot's work to need three human sign-offs, and he wants one shared account's approvals to be ignored.

Agent Approval Check, the GitHub Action in anthropics/claude-code-action, exposes these settings as inputs:

| Input | Default | Meaning |
| --- | --- | --- |
| `required_approvals` | `2` | Distinct human approvals needed. |
| `agent_emails` | `noreply@anthropic.com` | Committer emails that mark a commit agent-authored. |
| `agent_logins` | `claude[bot],claude-code[bot]` | Logins treated as agents, as PR author or approving reviewer. |
| `excluded_approvers` | empty | Logins whose approvals never count. |
| `github_token` | `${{ github.token }}` | Needs `statuses:write` and `pull-requests:write`. |

Devin sets `required_approvals` to 3, lists his bot's committer email in `agent_emails` and its login in `agent_logins` next to the Claude values, and puts the shared account in `excluded_approvers`.